Noor's travel start-up has no traditional server. Its backend logic runs on Cloudflare Workers, and a newer landing-page project uses the Vercel Edge Runtime. She wants Claude to write itinerary suggestions and has started sketching a separate Node.js machine whose only job would be to relay those calls.

She can drop that plan. The Anthropic SDK for TypeScript, which gives server-side TypeScript or JavaScript applications access to the Claude API, lists both Cloudflare Workers and the Vercel Edge Runtime as supported runtimes. Noor can use the library directly in each project.

She installs it with `npm install @anthropic-ai/sdk`, imports the client with `import Anthropic from '@anthropic-ai/sdk';`, creates it with `new Anthropic`, supplying her key through the `apiKey` option, and sends requests with `client.messages.create`. If her team writes that code in TypeScript, the compiler must be version 5.0 or later.